An edit report can arrive later than the request that introduced the edit. In a Claude API conversation with preserved thinking, a harness might move to an older model and, in the same step, re-render its prompt or tools or strip thinking. Nothing flags the edit during the older model's turns. It appears only once the conversation returns to the model it left, which is the behavior on a downgrade from Claude Fable 5.1: reporting waits for the next Claude Fable 5.1 turn.